When an MCP (Model Context Protocol) server lives on a different machine from the client that uses it, their messages have to cross a network. MCP carries them as JSON over HTTP, with traffic flowing both ways between the local client and the remote server. The transport that provides this connection to remotely hosted servers is called streamable HTTP.